The README for a spreadsheet tool tells Hana, a data analyst, to run a line beginning with `npx -y` and to set one environment variable. It was written for a different AI client and never mentions Claude Code.

A launch command that uses `npx`, `uvx`, or a binary means the MCP (Model Context Protocol) server runs on her own machine as a local stdio process. She adds it to Claude Code in this shape:

```bash
claude mcp add <name> --env <KEY>=<value> -- npx -y <MCP_SERVER_PACKAGE>
```

The whole launch command belongs after the `--` separator. That way a flag such as `-y` reaches the command that starts the server, and Claude Code doesn't read it as one of its own options. The variable goes in `--env`, placed after the server name and before `--`. A name placed directly after `--env` would be read as another pair and rejected.